**Claude Tag**

Claude Tag is an @Claude in Slack that is managed by an organization. It runs on the same cloud infrastructure as Claude Code cloud sessions, which are the Claude Code sessions you can start from a browser, phone, Desktop app, or terminal and run in the cloud. Claude Tag differs in where people meet it: in Slack, as @Claude.